The product manager for an online booking platform keeps hearing that the payment service is unreliable, and he wants to understand what is happening in the live system and help get it fixed. His team monitors production with Datadog.

According to its listing on Claude's marketplace, the Datadog connector addresses both parts of his goal. The listing says users can "Ask questions about your production applications," which covers his wish to understand the running system. It also says they can "Identify, visualize, and remediate issues in your critical services," which covers finding the problem, seeing it, and correcting it. Because the connector works through natural language inside Claude, he can phrase a question about the payment service as he would to a colleague, after adding the connector with the listing's "Add to Claude" button.